**Can I keep one `ant` profile for both admin tasks and normal Claude calls? Switching sounds tedious.**

Use two. Each Anthropic CLI profile stores an OAuth scope set, and that set rides on every token the profile mints. If your only profile has a privileged scope such as `org:admin`, even a routine inference request goes out with a token carrying organization-administration rights. Keep privileged work on a dedicated profile, say `admin`, and everyday inference on an unprivileged one such as `default`.

Switching takes one flag or one environment variable:

```sh
ant --profile default models list
ANTHROPIC_PROFILE=default ant models list
```

Substitute `admin` when a command needs the privileged scope. Whenever you're unsure what you are about to send, `ant auth status` shows what the active token carries.